**Why doesn't my Google Cloud connection work when I DM @Claude?**

*Q: I just connected a Google Cloud identity for Claude Tag. I opened a direct message with @Claude to try it quietly before telling the team, and it can't use the connection. Did I break the setup?*

This test doesn't tell you whether the setup is broken, because it ran in the wrong place. Federated connections in Claude Tag, where Claude exchanges a short-lived identity token instead of using a stored key, work only in agent sessions, such as a Slack channel. That includes Google Cloud identity connections. A direct message with `@Claude` is a personal session, so a test there won't work. Move to a Slack channel where the identity's connection applies, start a new thread, and run your test there.